An error saying `compaction` is not one of the expected content block types appears in the logs of a furniture-assembly helper, right after a long chat was summarized successfully. The developer suspects a corrupted summary and starts inspecting it.

The summary is fine, and the follow-up request simply lacks a header. On-demand compaction on the Claude API is in beta, and `compact-2026-09-04` is required on the compaction request and on every later request carrying the signed `compaction` block. The two omissions produce different 400 errors. A compaction request without the header says the parameter `requires anthropic-beta: compact-2026-09-04`. A later request without it gets the block-type validation error, which never mentions the header. The Python fix is to pass the beta on each turn:

```python
response = client.beta.messages.create(
    model="claude-opus-5-6",
    max_tokens=8192,
    betas=["compact-2026-09-04"],
    messages=history,
)
```